# Anatomy of a request: the ZDR eligibility update on a Claude user profile

One HTTP call tells Anthropic that a customer of yours (an "end customer") may be offered zero data retention (ZDR) on the models that your Platform Zero Data Retention terms cover. Here it is without the authentication and other standard headers:

```http
POST /v1/user_profiles/uprof_011CZkZCu8hGbp5mYRQgUmz9
anthropic-beta: platform-efs-attestation-2026-11-05

{
  "policy_attestations": {
    "efs_edc_20261119": {
      "type": "list",
      "eligibility_list_id": "elst_011CZkZEw1jJdr7oATSiWoB2"
    }
  }
}
```

**The path.** The `uprof_` ID identifies the user profile that stands for one end customer. The mark applies to the company you checked and to nobody else, so that profile must never be shared with another customer.

**The header.** This is a beta feature. `anthropic-beta` has to contain `platform-efs-attestation-2026-11-05`, and it must not contain any beta with a name beginning `user-profiles-`.

**The key.** Only `efs_edc_20261119` is written. Any other keys already in `policy_attestations` are left untouched.

**The value.** Two shapes exist:

- `{"type": "list", "eligibility_list_id": "elst_..."}` is for a customer matched against Anthropic's eligibility list. The ID is that of the list version used for the match.
- `{"type": "policy"}` is for a customer who satisfies criteria that Anthropic approved in writing. An organization that has to name a list version gets a `400` error if it sends this shape.

**Afterward.** The response carries the mark in `policy_attestations`. To see it again, retrieve the profile and include the same `platform-efs-attestation-2026-11-05` header. Every request made for this end customer should then carry the profile's ID.